**Matching the reply filename to the printed session ID**

A test script for a Claude Code self-hosted environment knows its session by the `session_...` ID that the dispatch CLI printed, and it looks for the reply in `$E2E_REPLY_DIR/<session_id>.txt`. The capture Stop hook on the runner sees that identical ID with a `cse_` prefix, so it swaps prefixes to produce a matching filename:

```sh
sed 's/^cse_/session_/'
```

The `cse_...` value being converted comes from the environment variable `CLAUDE_CODE_REMOTE_SESSION_ID`. Self-hosted environments are in public beta, for Team and Enterprise plans.